Turning off VS Code's telemetry setting carries over to Claude Code from version 2.1.311: while it is off, sessions that the Claude Code extension launches fetch no feature flags and send neither usage metrics nor error reports. The extension achieves this by starting those sessions with `DISABLE_TELEMETRY` set.